To have Anthropic accept JWTs signed with your own keys in Claude Platform OAuth (beta), your organization registers the identity provider that signs them. The identity provider is your own signing service, which publishes its public keys as a JSON Web Key Set (JWKS). The registration takes place in the Claude Console, and the feature to use there is Workload Identity Federation.